**Pre-launch checklist for a streaming Claude search feature in Python**

Work through these items before shipping a feature that streams Claude Messages API answers with web search through the Python SDK.

**1. The basic request matches the known-good shape.**

```python
client = anthropic.Anthropic()

with client.messages.stream(
    model="claude-opus-5-6",
    max_tokens=1024,
    tools=[{"type": "web_search_20250305", "name": "web_search", "max_uses": 5}],
    messages=[{"role": "user", "content": question}],
) as stream:
    for text in stream.text_stream:
        print(text, end="", flush=True)
```

**2. Tool validation accepts the short definition.** A helper written for custom tools like Anthropic's `get_weather` example may insist on `description` and `input_schema`. The web search entry in Anthropic's streaming example has neither, only a type, a name and `max_uses`.

**3. Received content is saved as it arrives.** Network issues, timeouts and other errors can interrupt a stream. On Claude 4.5 models and earlier, resuming from the interruption avoids re-processing the whole response, and that depends on having kept the partial text.

**4. The continuation request fits the model.** On Claude 4.5 and earlier, the saved text starts a new assistant message. On Claude 4.6 and later, which covers `claude-opus-5-6` above, the same capture-and-resume strategy applies, but the saved text goes in a user message with an instruction to continue:

```python
# Claude 4.5 and earlier
{"role": "assistant", "content": partial}

# Claude 4.6 and later
{"role": "user", "content": f"Your previous response was interrupted and ended with {partial}. Continue from where you left off."}
```

Either way, the client then streams the rest.

**5. Recovery respects its limits.** Resume from the most recent text block, since tool use and thinking blocks cannot be partially recovered. An interrupted stream that uses structured outputs or strict tools is discarded and resent. Requests that enable Resumable Messages (beta) have separate steps based on a resumption token.